**Q: Quick terminology check for a bibliography. Is the Claude 2 document officially the "Claude 2 System Card"?**

No, its title is Claude 2 Model Card. The two oldest documents that Anthropic lists for Claude use "Model Card" in their titles where later ones use "System Card":

- Claude 2 Model Card, which documents the Claude 2 models: https://www.anthropic.com/claude-2-model-card
- Claude 3 Model Card, which documents the Claude 3 models: https://www.anthropic.com/claude-3-model-card

The wording carries into the addresses, since both end in `-model-card`. If your bibliography also cites Claude 3, give it the same treatment and write "Claude 3 Model Card".